The variance-analysis skill in Anthropic's finance plugin (knowledge-work-plugins repository) tells Claude to present a waterfall, the bridge from a starting amount to an ending amount through signed drivers, as plain text when a charting tool is not available. The starting amount sits at the top and the ending amount at the bottom. Between them, each driver has its own line marked `[+]` or `[-]` with its signed amount. A final net variance line states the dollar amount, the percentage and whether the result is favorable or unfavorable.